**`updatedPermissions` in a Claude Code PermissionRequest hook**

`updatedPermissions` is a field in the `decision` object of a Claude Code `PermissionRequest` hook, valid only with `behavior: "allow"`. It holds an array of permission update entries, which change permission rules, the permission mode, or working directories as the request is allowed. The hook's input has an optional `permission_suggestions` array made of the same kind of entries, so the hook can copy one of those suggestions into `updatedPermissions` unchanged.